**Questions a new teammate asks about skills stored in Git (Claude Managed Agents)**

These answers cover Claude Managed Agents, which is in beta under the header `managed-agents-2026-04-01`. A skill is a directory of instructions and supporting files, centered on a `SKILL.md` file, that gives an agent expertise in a domain.

*Why can our agent use skills that nobody uploaded?*
Its sessions mount a repository through a `github_repository` resource. As each session starts, the platform scans the `.claude/skills` directory at the root of that repository and makes every skill it finds available. Nothing has to be uploaded, and nothing has to be listed in the agent's `skills` array. Amazon Bedrock works differently: agents there get skills from folders, without a GitHub repository or the Skills API.

*What is the agent told about each one?*
It gets three things: the skill's name, its description, and its path in the sandbox. The agent opens `SKILL.md`, along with any scripts and resources the skill ships, when a task matches.

*Is there a separate format to learn?*
No. A skill kept in a repository uses the same `SKILL.md` format as a custom skill uploaded to the workspace.

*We already attach a skill with the same name. Which one wins?*
Neither replaces the other. Repository skills and attached skills coexist, and when names collide, whether with an attached skill or with one from a second mounted repository, the agent receives both, each with its own path.

*Who checks these skills before they load?*
The platform has no review step for them. They are agent instructions, so whoever can commit to the repository can add or alter one, and tools such as `bash` and `web_fetch` let those instructions act. Mount only repositories you trust, and read `.claude/skills` first if outsiders contribute.